**Comparison: what each guideline section needs for each score**

Tribe AI's Brand Voice plugin for Claude Cowork (in the anthropics/knowledge-work-plugins repository) generates brand guidelines. The confidence scoring methodology in its guideline-generation skill explains how High, Medium and Low scores are given to guideline sections and how they should be read. Five sections have their own evidence standards.

| Section | High | Medium | Low |
|---|---|---|---|
| Voice Attributes | In the official brand guide and also demonstrated in templates or calls | In one document type only, or inferred from multiple conversations | Inferred from a single source or from indirect evidence |
| Messaging Framework | Value propositions documented in official materials and also used consistently in sales conversations | Documented but not observed in practice, or observed but not documented | Extracted from a single pitch deck or single call |
| Tone Matrix | Explicit tone guidance exists for the context and matches observed behavior | Inferred from 3+ examples of content in that context | Inferred from 1-2 examples, or extrapolated from similar contexts |
| Terminology | Explicitly listed in a style guide or glossary | Consistently used in templates and calls (pattern-based) | Seen in a single document, or inferred from brand personality |
| Language Patterns (from transcripts) | Observed in 5+ calls across multiple speakers | Observed in 3-4 calls, or from a single top performer | Observed in 1-2 calls only |

For Voice Attributes, Messaging Framework and Tone Matrix, a High score needs both written guidance and evidence from practice. Terminology reaches High on an explicit listing alone. Language Patterns is scored on the number of calls and on whose speech shows the pattern.